When auditors need a record of how an organization's Claude security settings compare with Anthropic's recommendations, an Owner or the Primary Owner can produce one by downloading a page from Organization settings as a report. The page in question is the security center, in beta for Claude Enterprise as of November 5, 2026. Anthropic describes it as guidance rather than a certification.